`github.com/anthropics/anthropic-sdk-go/v2/mcp` is the path of the `mcp` subpackage in the Anthropic Go SDK. The client-side MCP helpers for Go live there, and they convert between Model Context Protocol (MCP) types and Claude API types when your program manages its own MCP client connection. The subpackage builds on the MCP Go SDK.

```bash
go get github.com/anthropics/anthropic-sdk-go/v2/mcp
```